A service whose status is anything other than `.initial` skips initialization in the Contact Center iOS examples of the partner-built Zoom plugin. The order is the same for chat, video and scheduled callback: obtain the service, assign its delegate, test the status, and only then initialize it with the channel's `ZoomCCItem`.

```swift
let scheduled = ZoomCCInterface.sharedInstance().scheduledCallbackService()
scheduled.scheduledCallbackDelegate = self
if scheduled.status == .initial {
    scheduled.initialize(with: item)
}
```

The call guarded by that `status == .initial` test is `initialize(with: item)`.